**I want my MCP prompt to point at a source file without stuffing the whole file into the message. Is that possible?**

Yes, with a resource link. The Model Context Protocol (MCP) specification version 2026-07-28 says prompt messages may include links to resources, to provide additional context or data without embedding the resource contents directly. The message returns a URI, which the client can fetch. Use the content type `resource_link`:

```json
{
  "type": "resource_link",
  "uri": "file:///project/src/main.rs",
  "name": "main.rs",
  "description": "Primary application entry point",
  "mimeType": "text/x-rust"
}
```

Here the message gives the Rust file's location, name, description and MIME type, but none of its code. Including resource links is optional for a server.